**`/model <name>` with a restricted model**

Typing `/model <name>` in Claude Code for a model the organization restricts is rejected, and the session keeps its current model. The wording depends on where the restriction was set. For a model disabled in the claude.ai admin console:

```text
Model '<name>' is restricted by your organization's settings. Run /model to choose a different model.
```

For a model that managed settings exclude:

```text
Model '<name>' is not available. Your organization restricts model selection.
```